Custom connectors and custom MCP servers let a Claude Tag admin add any app that has an API. This includes services for which Claude Tag provides no per-service connection guide. The page Connect a custom service describes the credential types and form fields involved. As with every Claude Tag connector, the account used should be one dedicated to Claude, because anyone in a channel where it applies can use it through Claude.